**`adaptive` and `enabled` in `ThinkingTypes`**

`adaptive` and `enabled` are two keys of `ThinkingTypes`, the Claude Models API object that says which `thinking.type` values a model accepts. The `adaptive` key reports whether the model accepts thinking type 'adaptive', in which the model decides whether and how much to think. The `enabled` key reports whether it accepts thinking type 'enabled', which is extended thinking with a `budget_tokens` value set by the caller.

```
adaptive: CapabilitySupport
enabled: CapabilitySupport
```